Couples using a wedding-website builder expect the "try another look" link to show something new. The developer once got that effect by adjusting `temperature`, and now needs another way on Claude Opus 4.8, whose default design style is persistent.

The approach that fits is to make Claude Opus 4.8 offer choices before it writes the page:

```text
Before building, propose 4 distinct visual directions tailored to this brief (each as: bg hex / accent hex / typeface — one-line rationale). Ask the user to pick one, then implement only that direction.
```

Each of the four proposals arrives as a background color, an accent color and a typeface, with a single line of reasoning. The couple chooses, and the model builds that direction alone. The step breaks the default style, hands control to the user, and yields meaningfully different directions from one run to the next.